Hannah teaches programming at a community college and has written a small fix for the Anthropic SDK for Python as a demonstration for her class. Opening the pull request form, she must choose which line of development to merge into, and two candidates look plausible.

The CLAUDE.md contributor guide in `anthropics/anthropic-sdk-python` settles it with a short rule: "Target the default branch, never `next`." In the public repository the default branch is `main`, so that is the base she selects. The `next` branch is never a valid target for a pull request, and the guide refers readers to its Branches part for more on the branch setup.

Hannah sets the target to `main`, checks that the pull request holds one logical change as the guide also requires, and submits it.